**A token cost item from Get Cost Report**

Get Cost Report (`GET /v1/organizations/cost_report`), a legacy Claude API endpoint, describes a token charge with values like these from Anthropic's example response:

```json
"context_window": "0-200k",
"cost_type": "tokens",
"description": "Claude Opus 5.5 Usage - Input Tokens",
"inference_geo": "global",
"model": "claude-opus-5-5",
"service_tier": "standard",
"speed": "standard",
"token_type": "cache_creation.ephemeral_1h_input_tokens"
```

`inference_geo` is always `null` when results aren't grouped by inference geo, and the other seven fields are `null` unless the request groups by description. New integrations should use `GET /v1/organizations/analytics/cost` instead.